**Two kinds of failed build**

Dev is on call for his company's CI system. A job that checks an internal Claude Code plugin has gone red, and the plugin's author insists that the plugin has no errors. Dev needs to know what stopped the job.

The job runs `claude plugin validate`, and its verdict line answers the question. The command exits `1` in both of these cases, with different wording:

* `Validation failed` means the validator found an error.
* `Validation failed (--strict treats warnings as errors)` means it found a warning while `--strict` was on.

The `--strict` flag fails the run on things the runtime tolerates, such as unrecognized fields and missing metadata. Dev's log shows the second line:

```bash
claude plugin validate ./my-plugin --strict
# Validation failed (--strict treats warnings as errors)
```

The author was right about errors. The warnings, printed with their paths, are what need fixing.